Quality control for a brewery's product-description generator consists of its developer skimming the new blurbs before they are published. He has three ideas for lowering the Claude API bill: cache the brand guide, move the generation into batches, and pick a different model. He plans to approve all three by eye.

Manual review can gate the first two. Prompt caching and batch processing are free wins, changes that lower cost without lowering output quality, and his own reading is an acceptable check on them. The model change is a tradeoff: it exchanges cost for intelligence, as budgets, effort and multi-model architectures do. When manual review is the only check, it never clears a tradeoff. That idea stays marked "needs an eval before applying" until the description generator has an eval covering it.